A team that wants Claude Code traffic to pass through a gateway on its own Google Cloud infrastructure, with Google Cloud's Agent Platform answering the model requests, can begin with the Google Cloud example of Claude apps gateway. Two compute choices are covered there: Cloud Run and GKE. The team should expect to change the setup to suit its environment, because the example represents one way to run the gateway on customer-managed infrastructure and does not carry the status of a supported production deployment.